To show that a change made during a code modernization is correct, a team can require a passing run of the original test suite, passing results for every test Claude wrote during the project, coverage at an agreed threshold, and performance benchmarks inside an agreed bound. These test-based checks appear among the conditions that usually make up a "certificate," meaning the bar each change has to clear. Jonah Ezekiel and Lexie Tonelli describe them in Anthropic's September 23, 2026 article "How to prepare for AI-driven code modernization projects."